**Strict tool use and how strict inputs stream**

Strict tool use makes the inputs that Claude passes to a tool follow that tool's JSON Schema. It is a Claude Messages API feature, and it interacts with another one. Fine-grained tool streaming sends a tool's input to the client while Claude writes it, without the server first buffering the JSON and checking it. On models later than Claude 5.5 there is an exception: the input for a strict tool can reach the client in larger parts, or all at once.